**Q: Zoom error codes 124, 1001 and 3000: meanings?**

The table of Zoom error codes in the Zoom plugin's common-errors reference, found in Anthropic's `knowledge-work-plugins` repository, lists all three for the Zoom REST API. Code `124` comes with HTTP 400 and means an invalid parameter, with a wrong type or value; validate your parameters against the API docs. Code `1001` comes with HTTP 404 and means the user does not exist, because of an invalid userId or wrong usage of the `me` keyword. Code `3000` also comes with HTTP 404 and reads "Cannot access webinar info": the webinar doesn't exist or you have no access, so check the webinarId and the scopes.